**Q: I assumed the Blender connector in Claude was a hobby project from some community member. Who made it?**

It came from the Blender developers themselves. They built the Blender connector, and it was released as part of Claude for Creative Work. The connector links Claude to a running copy of Blender and gives Claude access to your open scene through Blender's Python API. You can find it by browsing connectors in Claude Desktop and searching for Blender. It also needs a companion add-on installed inside Blender, which you get from the Blender MCP Server page.